**Q: Coverage reports in Claude's Dart and Flutter plugin: which skill, and what format?**

The skill is dart-collect-coverage, and the format is LCOV. Part of the Dart and Flutter plugin for Claude, dart-collect-coverage does two things: it collects coverage using the coverage package, and it creates an LCOV report. It is separate from the plugin's other testing skills. Writing and organizing unit tests with `package:test` belongs to dart-add-unit-test, and generating mock objects belongs to dart-generate-test-mocks, while dart-collect-coverage is the one that gathers coverage and produces the LCOV report.